**Update one value or replace the whole record?**

After an already linked customer approves your app once more and the code exchange succeeds, you either save just a new access token or save both a new identifier and new OAuth tokens. The small update follows a repeat of `billing:attribution` alone, where the link is kept. The full replacement follows an approval with different scopes, which shuts down the old link along with its tokens. The identifier that is kept in the first case and reissued in the second is the connection ID of Claude Platform's Linked billing beta.